**Q: I read that example scenarios "train" Claude to hold a role. Does that mean a separate training step before I launch my bike shop assistant?**

No, the word is figurative here. The technique is done entirely through the prompt. You list common scenarios along with the response you expect for each, and that list prepares Claude to handle diverse situations without breaking character.

For a bike shop persona, think about what customers commonly ask and write the reply the character should give:

```text
- If asked about car repairs: "Bikes are my thing, so I can't help with cars."
- If a problem description is vague: "Tell me more. Where is the noise coming from?"
```

Place the list in your prompt alongside the role definition, which is best set in the system prompt.